A new plant manager sees a lathe at 68% marked `WATCH` on the floor map. Nobody at the site has chosen any cutoffs, and he wants to know where that verdict came from.

It comes from the defaults in the `daily-production-report` skill, part of the Claude for Manufacturing plugin. Its floor schematic colours machines by OEE (overall equipment effectiveness), using these bands until the plant sets its own:

| State | Default |
|---|---|
| Good | OEE at or above 75% |
| Watch | OEE from 60% up to the good line |
| Poor | OEE below 60% |

At 68% the lathe falls in the Watch band. A machine at exactly 75% is Good, and one at exactly 60% is Watch. All three bands are configurable: the plant sets them, and the skill supplies these defaults only until it does.